**Lab exercise: measuring token use after a move from Claude Opus 4.7 to Claude Opus 4.8**

*Aim.* Check, on your own prompts, how many output tokens go to thinking on each model through the Claude Messages API.

*Background.* With adaptive thinking enabled, Claude Opus 4.8 (launched May 28, 2026) reasoned only when a turn called for it. Compared with Claude Opus 4.7 at the same effort level, it wasted fewer thinking tokens. The condition about effort shapes the experiment, because a comparison across different levels does not test that claim.

*Step 1: fix the effort level.* At launch the effort parameter on Claude Opus 4.8 defaulted to `high` everywhere, from the Messages API to Claude Code. Set one level explicitly for both models.

*Step 2: enable adaptive thinking* and send a mix of trivial and hard turns to each model.

*Step 3: record the thinking count.* A response field added on May 27, 2026 reported how many of the billed output tokens were extended thinking:

```
usage.output_tokens_details.thinking_tokens
```

It required no beta header. If your harness streams, take the number from the final `message_delta` event, the only event that carried the breakdown.

*Step 4: explain prompt cache misses separately.* A miss means the cached start of the prompt, the prefix, was not reused, which is a different matter from thinking. Cache diagnostics, a beta released May 13, 2026, handled it. A request with the `cache-diagnosis-2026-04-07` beta header and `diagnostics.previous_message_id` received a `cache_miss_reason` locating where the prefix and the previous turn diverged.

*Report.* Tabulate thinking tokens per turn for both models, with trivial and hard turns in separate columns.